Claude Mythos 5 appears in just one of the three AWS model lists for Resumable Messages, the beta in which the Messages API pauses a turn and returns a token for continuing it. That list belongs to Amazon Bedrock, where the beta is offered outside AWS GovCloud. Amazon Bedrock (bedrock-runtime) names Claude Mythos 5.2 and Claude Mythos 5.1 but not Claude Mythos 5, and Claude Platform on AWS names no Mythos model.